To read the transcript of a conversation that a Claude Enterprise user ran on their own machine, call `GET /v1/compliance/apps/sessions/local/{session_id}/messages`. If metadata about that single session is enough, use `GET /v1/compliance/apps/sessions/local/{session_id}`. To discover sessions in the first place, request the metadata listing at `GET /v1/compliance/apps/sessions/local`. These three calls make up the local session endpoints of the Compliance API, and the scope that all of them demand on the Compliance Access Key is `read:compliance_user_data`.